The conference team lead at an event planning firm works all day in one long Claude conversation that spins off a thread for every task, yet the managers' mobile app never lists her project.

The app calls only one of the two project usage endpoints in the Claude Enterprise Analytics API. The endpoint it uses, `/v1/organizations/analytics/apps/chat/projects`, reports classic projects only, and a classic project bundles chats. Her project belongs to the new projects experience, in which a project is one ongoing conversation where Claude coordinates related work and starts a thread for each task. Those projects are reported by `/v1/organizations/analytics/projects`.

No project ID appears on both endpoints, so covering the organization's project usage takes a call to each:

```python
BASE = "https://api.anthropic.com/v1/organizations/analytics"
PROJECT_URLS = [
    f"{BASE}/apps/chat/projects",  # classic projects
    f"{BASE}/projects",            # new projects experience
]
```